**Q: Project's over. How do I cut off an external person's access to my Claude artifact, and how long until it takes effect?**

It takes effect right away. Open the artifact on the web or in Claude Desktop, click "Share," and look under **Invited from outside your organization**. Everyone you've invited by email (a beta feature on Pro, Max, Ultra, Team, and Enterprise plans) is listed there, and invitations that are still pending show when they expire.

From that list you can remove the person entirely. If you'd prefer to keep them on with fewer abilities, change their access level in the same place, for example from Editor to Viewer.